If you need a Claude API endpoint that the beta Anthropic Rust SDK doesn't wrap in a method of its own, the same client can still reach it by path. A POST to the example path `/v1/widgets` with a JSON body is written as follows:

```rust
let body = json!({ "name": "my-widget" });
let widget: Value = client.post("/v1/widgets").json_body(&body).await?;
```

The result arrives as a JSON `Value`. Besides `post()`, the client has `get()` and the other HTTP methods for this purpose.